**Briefing: Aura Intelligence and Claude in Amazon Bedrock**

**Company.** Aura Intelligence is a small software business located in North America. Its product is an AI-driven platform for Organizational Decision Intelligence, abbreviated ODI, which converts billions of workforce data points into a basis for decision-making.

**Customers.** The platform serves three groups: management consulting firms, private equity firms and hedge funds.

**Technology.** Aura runs Claude through Amazon Bedrock, and Anthropic's case study lists AWS as the partner.

**Reported accuracy.** Anthropic's case study states that Aura reached 94% accuracy in overall classification tasks. In three sectors, namely tech, finance and medical, the reported accuracy was 100%.

**Reported coverage.** The same case study says that this accuracy enabled Aura to bring its unclassified data rates below 8% across industries. It describes the rate as a crucial metric for the customers who make significant financial decisions on the strength of Aura's insights.

**Work in progress.** When the case study was written, Aura was launching APIs with major high-frequency trading hedge funds and was developing new sentiment analysis capabilities. Setareh Lotfi, technical leader at Aura, described the company's aim for its reporting: "We want to automate these reports and ensure people can access insights as quickly as opening their email, rather than building reports from scratch."